Before helping her father set up an assistant for his store, a daughter wants to know which details will end up on file. The gotchas file of the smb-onboard skill in Anthropic's Small Business plugin includes a sample business profile, filled in with example data for a hardware store:

```
Business: Lakewood Hardware — retail hardware store
Size: 4 people (including owner)
Top headaches: cash flow gaps · slow-paying contractors · scheduling part-timers
Connected tools: QuickBooks, Gmail
Country: US
Currency: USD
Financial year end: 31 December
Weekly cadence: weekly check-in every Monday
Onboarded: 2026-04-23
```

The sample has nine fields: Business, Size, Top headaches, Connected tools, Country, Currency, Financial year end, Weekly cadence and the Onboarded date. The skill tells Claude to show a block like this and wait for approval before saving, so her father can correct any misheard answer.